Fan-out is Step 3 of the tabular-review skill in the corporate-legal plugin of Anthropic's claude-for-legal repository. It runs one sub-agent per document, in parallel. Each sub-agent is told to read the entire document, "not a RAG chunk — the whole thing," and to find the relevant provision for each column. It then returns a structured row holding, for every column:

```
{value, state, quote, location}
```